**Q: What does Anthropic's small-business plugin mean by a "quotable" passage on a website?**

The content rewrite guide in the plugin's seo-ai-visibility skill defines it as a specific, checkable fact in a complete sentence. Its examples come from an HVAC business. "Tune-ups start at USD 89 and take about an hour" replaces "Competitive pricing on our comprehensive service." A list of named towns replaces "Proudly serving the tri-state area." "Emergency service, 7 days, usually on site within 2 hours" replaces a vague promise of fast, reliable response. A founding year and license number replace "Decades of trusted experience." The guide calls adjectives unquotable because they say nothing a machine can verify or a customer can act on.